`windows-uninstall` is the first step in returning to an earlier Anthropic Sandbox Runtime (srt) release on Windows. It must be run with the newer release, the one that keeps write grants on project directories between sessions, before the older one is installed. The alternative is `srt-win acl forget --all`, run as each user who ran sandboxed sessions. An older install does not know about the kept grants and does not remove them, and under its token they would let any sandboxed command write those directories. `srt-win user status` lists the directories still carrying one under `persistent_grants.roots`.